A man who sells kitchenware knows he wants a promotion but can only think of marking everything down. The "Recommended offers" section in the retail boutique example of the content-strategy skill, part of Anthropic's Small Business plugin, shows three kinds of offer for a sample vintage clothing boutique.

The first is a bundle: jacket, tee and belt sold as a styled outfit at a 5–10% bundle discount. The second is a flash sale in mid-July, with 15% off slower items to build July traffic, since that shop is quiet in July–August. The third is a free perk, where the first buyer gets a free styling guide or cleaning cloth.

The items and percentages are specific to the sample shop. The kitchenware seller can borrow the three types and fill them with his own products and slow month.